# Questions from Claude Code users after an LLM gateway rollout

These answers apply to Claude Code when it sends model requests through an LLM gateway, a proxy run by your organization.

**I set `CLAUDE_CODE_DISABLE_NONESSENTIAL_TRAFFIC=1`. Why does monitoring still show calls to `api.anthropic.com`?**
That variable stops background requests like telemetry and version checks, but the domain safety check of the WebFetch tool is unaffected and still uses that host. If your network blocks the host, add `skipWebFetchPreflight: true` to your settings.

**Does anything else stay on?**
Yes. Claude Code adds the official plugin marketplace on your first interactive terminal session regardless of the variable. Plugin marketplace requests are controlled separately.

**How do I tell whether gateway model discovery ran?**
Discovery, enabled with `CLAUDE_CODE_ENABLE_GATEWAY_MODEL_DISCOVERY=1`, fetches the gateway's models for the `/model` picker. Run `claude --debug` and read the lines tagged `[gatewayDiscovery]` in `~/.claude/debug/<session-id>.txt`. You get a count of cached models on the first success and another entry only after the gateway's list changes. Failures such as a `404`, timeout or redirect are logged there as well.

**Can a credential helper run on Windows?**
It can. An `apiKeyHelper` is a command that prints the gateway credential to stdout, and because Claude Code runs it through the system shell, a Windows helper may be an executable or a PowerShell invocation. Put it in `%USERPROFILE%\.claude\settings.json` with the backslashes escaped:

```json
{
  "apiKeyHelper": "powershell -NoProfile -File C:\\scripts\\get-gateway-key.ps1"
}
```

The command must output only the credential; on Claude Code v2.1.227 or later, an extra banner or log line makes it fail.